Deciding whether a new project should be built at all is part of the job that one Claude Marketplace plugin claims for itself. By its listing's account, the plugin starts with research ahead of any new build, compares every available route (leaving the thing unbuilt is among them), and asks the user only for information that nobody else has. That plugin is KitScout, and its page is claude.com/marketplace/plugins/kitscout.